**`query_engine.query(...)` in the multi-document agents recipe**

`query_engine.query(...)` is the entry point for questions in the Claude Cookbook recipe "Multi-document agents" (LlamaIndex, Python, published March 2, 2024). The call selects a specific document agent, and that agent picks the vector tool or the summary tool based on the query.

```python
response = query_engine.query("What is the population of Toronto?")
display(HTML(f'<p style="font-size:20px">{response.response}</p>'))
```

In this example the question goes to the Toronto `ReActAgent`, which calls `vector_tool`. The answer text is available in `response.response`, and `HTML` and `display` come from `IPython.display`.